# Four habits to drop when adopting Resumable Messages

Resumable Messages are a beta feature of the Claude Messages API (header `resumption-2026-10-08`). One assistant turn can pause, return a resumption token, and continue in a later request. These four habits cause trouble.

**Assuming the `resumption` field is always there.** A stop such as `end_turn` or `tool_use` returns no `resumption` field in `stop_details`. Check that the field exists, then that its type is `available`. If either test fails, stop resuming. In the Python SDK:

```python
def available_token(response):
    if details := response.stop_details:
        match details.type:
            case "max_tokens" | "server_timeout" | "pause_turn":
                resumption = details.resumption
                if resumption and resumption.type == "available":
                    return resumption.token
    return None
```

**Looping for as long as tokens keep coming.** One turn may pause many times. Every resuming request counts what Claude already produced as input, so each continuation adds to the bill. Pick your own limit for the turn and stop when you reach it.

**Expecting a token from every kind of request.** Adding a strict tool or an output format leaves the API with fewer places to pause. A request built that way can stop without handing you a token, so the code needs a path for that outcome.

**Dropping replayed deltas from the data.** A resuming request streams the unfinished block again from its beginning and flags the repeated output with `replayed: true`. Skipping belongs in the display, where the reader has already seen that text. The block you assemble still needs every delta, flagged or not.